**What's the reliable way to spot that my EFS S3 bucket has stopped receiving data?**

*Right now I just glance at the status in the Claude Console and figure an email will come if something breaks. Good enough?*

No. For a customer-owned Amazon S3 bucket used with Enterprise Frontier Safeguards (EFS, in beta), watch the bucket itself: while you send requests, new objects should appear under `slab/` or `safeguards-data/slab/`. Don't wait for a failure email, and don't trust the status alone. When Anthropic's daily check is inconclusive, the status stays unchanged even if the bucket has stopped working.

An empty prefix can have another cause. If you selected the storage destination for a workspace in the last few hours and nothing has arrived there, the change might not have taken effect.